**"Denylist only" and "No restrictions" in Claude Code**

"Denylist only" is the Claude Code MCP pattern that blocks known-bad servers, and an administrator configures it with `deniedMcpServers`. "No restrictions" is the pattern in which users add anything. It requires that no managed MCP configuration be deployed. Organizations that use the Enterprise Admin Console must also keep the **Allow local MCP servers** switch on for this unrestricted pattern.